**Live progress pane: when it opens**

The live progress pane is an early-access display in the code-modernization plugin for Claude Code, drawn beside the transcript while the plugin's commands run. It depends on Claude Code's function hooks, which are off by default and are enabled with `CLAUDE_CODE_ENABLE_FUNCTION_HOOKS=1 claude`. With the hooks on, the pane opens by itself under the fullscreen layout when the terminal is at least 144 columns wide and the workspace has an `analysis/` directory. A **hide** button at the top of the pane closes it.